Gustavo, a backend developer, has built a credentials object for his Python deployment bot, yet he is still adding the `Authorization` header to each call to a Model Context Protocol (MCP) server by hand.

In the MCP Python SDK, a client credentials provider, which authenticates an application with no user present, is attached to an `httpx2` HTTP client through `auth`. That HTTP client goes to `streamable_http_client`, and the resulting transport goes to `Client`:

```python
import httpx2

from mcp import Client
from mcp.client.streamable_http import streamable_http_client


async def main() -> None:
    async with httpx2.AsyncClient(auth=provider) as http_client:
        transport = streamable_http_client(
            "https://mcp.example.com/mcp",
            http_client=http_client,
        )
        async with Client(transport) as client:
            tools = await client.list_tools()
            print("Available tools:", [t.name for t in tools.tools])
```

Here `provider` is his existing `ClientCredentialsOAuthProvider` (client secret) or `PrivateKeyJWTOAuthProvider` (JWT private key) instance; the wiring is identical for both. The SDK acquires and refreshes tokens automatically, and `asyncio.run(main())` starts the program.